A coding bootcamp brings in new teaching assistants each term, and the program coordinator adds them to the school's Anthropic organization one at a time. Some drop out before accepting, and their pending invitations linger.

On Claude Platform, invites belong to the Admin API at `/v1/organizations/invites`. The Python SDK, in releases from August 26, 2026 on, exposes them as `client.beta.organization.invites` with three methods: `create` sends a new invite, `list` shows existing ones, and `delete` removes one. A start-of-term script can create an invite per assistant and later delete those no longer wanted.

```python
for invite in client.beta.organization.invites.list():
    print(invite)
```

In a terminal, the matching commands are `ant beta:organization:invites create|list|delete`. On the invite list, the CLI's `--limit` flag caps the results rather than setting a page size. An Admin API key (`sk-ant-admin...`) in `ANTHROPIC_API_KEY` works for these calls.